Some people who ask for a team report manage no team in Common Room, which shows up as an empty result from the `managedBy` lookup on `Persona` objects. In that case Claude is instructed either to ask which team is wanted or to use the team in `Me.personas`, the caller's own personas, on the condition that the user says it is theirs. The Common Room plugin's manager-report skill defines this fallback.